The Trussi AI plugin does more than read from the Trussi roofing CRM (customer relationship management system). Its Claude marketplace listing includes a group of capabilities headed "Take action (with your permissions)". These actions are adding comments, creating calendar events, creating quotes and moving projects through the pipeline. Each is available only within the permissions of the user who is connected.